# Mapping reviewer questions to hillclimb `state.json` fields

An engineer about to circulate a hillclimb eval report (built by the Claude API skill's eval tooling) can anticipate what reviewers will ask. The renderer that builds `report.html` displays the optional fields found in `state.json` and hides the others, so a question goes unanswered whenever its field is missing.

*Which data produced this?* Fill in `source`. The report shows it as a grey header bar, built from the data dir's relative `path`, `n_files`, an ISO 8601 `generated_at`, and `content_sha`, a sha256 over the sorted (relpath, file-sha) pairs.

*What does a passing grade mean?* Put the rubric in `metrics_md`, a top-level string of free-text markdown.

*What did a run cost, and how slow was it?* Runtime fields come from `perf_fields`, an array of `PerfField` objects. Omitting it selects a default set, which includes `cost_usd` and `latency_s`.

*Which number matters most?* `summary.test` is the headline split score, and the report draws it with CI (confidence interval) bars.

*A score on which metric?* Set `summary.headline_metric` to the id of the metric that `test`, `val` and `train` were computed over. The score-by-split chart uses it as its title.

*Why did the judge give that grade?* Judge explanations appear only if the state contains them, and the same is true of reps, splits, attachments and CIs.

A fragment answering two of these questions looks like this:

```json
{
  "metrics_md": "**grounded**: every claim cites a retrieved document.",
  "summary": { "headline_metric": "grounded" }
}
```